The Learning Style Plugin is a plugin in Anthropic's `claude-plugins-official` GitHub repository, stored in the folder `plugins/learning-output-style`. It merges two things: the Learning output style, which was never shipped, and explanatory functionality that gives educational insights about code. Both are delivered as a SessionStart hook, which adds the plugin's instructions at the start of each session.